Most of the choice between the Claude Console and the Admin API is up to you when you create a workspace for a customer who holds their own bucket under Enterprise Frontier Safeguards on Claude Platform. One response removes the choice. After it comes back from the API's create call, the workspace must be set up in the Console, where you select the customer, their bucket for both storage settings and any key. The response to watch for is `baa_confirmation_required`.